Setting and enforcing product settings across all the organizations in a tenant is the work of a tenant administrator in Claude for Government. The place designed for that role is the tenant-level Config page. An administrator with this responsibility uses it to choose defaults for the whole tenant and to lock the settings that organizations should not alter. It is found at **Settings > Config** while the admin portal is in the tenant view.